The Zoom plugin for Claude is a partner-built plugin for planning, building and debugging Zoom integrations, and its macOS Video SDK versioning reference addresses version jumps. One of its compatibility notes advises tracking deprecated APIs from the reference pages before jumping versions of the Zoom Video SDK for macOS. The tracking comes first and the version change follows.